**The user's latest turn has two text blocks. Do both get `cache_control`, and do I keep the markers from old turns?**

Mark only the second block, and leave earlier turns unmarked. The explicit multi-turn prompt caching pattern for the Claude Messages API has two breakpoints: one on the long system prompt block and one on the final block of the newest user message. The system looks up the longest previously cached sequence of blocks automatically, so a request within 5 minutes still reads previously marked turns from the cache. These are the Python SDK arguments:

```python
system=[
    {
        "type": "text",
        "text": "...long system prompt",
        "cache_control": {"type": "ephemeral"},
    }
],
messages=[
    # ...earlier turns, with no cache_control
    {
        "role": "user",
        "content": [
            {"type": "text", "text": "Good to know."},
            {
                "type": "text",
                "text": "Tell me more about Mars.",
                "cache_control": {"type": "ephemeral"},
            },
        ],
    },
],
```